A session is already running in the Claude Managed Agents beta with no spending limit, and its developer now wants one. That session cannot receive a cap, because caps are attached only in the create request. The rule is looser in the other direction: a cap supplied at creation can later be adjusted or taken off entirely. The setting that follows these rules is the optional `budget` object on session creation.